**Who reads my error text: the model or the script?**

*Curious intermediate user:* When Claude's code calls my tool and the tool blows up, how do I report that, and where does the report land?

*Answer:* Reply as you would with data: send a `tool_result` whose `tool_use_id` matches the call, and put the error message in the `content` string.

```json
{
  "type": "tool_result",
  "tool_use_id": "toolu_abc123",
  "content": "Error: Query timeout - table lock exceeded 30 seconds"
}
```

In programmatic tool calling on the Claude API (code execution tool `code_execution_20260120` or later), that error is delivered to Claude's running code, which can handle it. While programmatic calls are pending, the user message carrying this block may contain only `tool_result` blocks, so don't append explanatory text after it.